**Q: Deferred shutdown on Claude Code self-hosted runners: do idle sessions get dropped during the waiting minutes? Do timeouts still apply?**

Idle sessions stay by default, and the timeouts still apply. For the first `n` minutes after the first `SIGTERM` or `SIGINT`, a runner started with `--defer-shutdown-max-min <n>` (Claude Code v2.1.238 or later) serves its sessions normally. It keeps enforcing both `--startup-timeout-min` and `--kill-session-after-min`.

To shed idle sessions during that window, also set `--release-idle-session-min`. The runner then releases any session whose user has been idle that long, unless you hold that session. A released session resumes on a fresh runner when its user sends their next message. Without `--release-idle-session-min`, idle sessions remain on the runner through this stage. Self-hosted environments are in public beta on Team and Enterprise plans.